A market-research agent is spending faster than its developer expected, and his app's parser trips over one of the events it receives. He has been adding print statements to see both the running cost and the exact payload.

Both answers are in the Inspector, the side panel of the Console session viewer for Claude Managed Agents. Developers and Admins open a session from **Managed Agents**, then **Sessions**, and press `d`.

The **Session** tab shows the session's details and metadata, along with a chart of cumulative cost against the budget, so he can see how spending built up. The **Events** tab lists raw events in server order with the JSON for each one, which he can compare against his parser. It also has a **Deltas** view, covering messages that streamed while the page was open, so he should have the page open during a run to use it.